`https://pivot.claude.ai/msal-redirect.html` is a redirect URI that Microsoft sign-in for the Claude for Microsoft 365 add-in doesn't need. If the Entra app registration has it, the admin removes it, with one exception: it stays when a manifest's sign-in or Bedrock's sign-in uses that app in Office on the web. Microsoft sign-in itself uses `brk-multihub://pivot.claude.ai`, added on a Single-page application platform.